A spreadsheet copilot hands easy turns from Claude Fable 5.1 to Claude Fable 5. The developer set `prefix_mismatch_behavior` to `"error"`, expecting a failure whenever reasoning goes missing, yet every switched request returns 200.

That setting governs the prefix check, which detects edits to the history before a `thinking` block. A separate model check asks whether the current model can read the block, and it has no error setting. As of 2026-09-03, the Claude API drops an unreadable block and returns 200 in both `"error"` and `"drop_block"` modes.

To see these drops, the developer turns on the beta header and reads `input_transformations` in the response. Each dropped block appears in this shape:

```
{"type": "thinking_dropped", "reason": "model_binding_mismatch", "path": ...}
```

Looking for a diagnosis header will turn up nothing here, since that header belongs to the prefix check.